**Q: Does Linear go under `tools` or `mcp_servers` when I update a Managed Agents session from Python?**

It goes under both. The `mcp_servers` entry gives the server's name and URL, and an `mcp_toolset` entry in `tools` refers to it through `mcp_server_name`. With the Python SDK for Claude Managed Agents (beta):

```python
client.beta.sessions.update(
    session.id,
    agent={
        "tools": [
            {"type": "agent_toolset_20260401"},
            {"type": "mcp_toolset", "mcp_server_name": "linear"},
        ],
        "mcp_servers": [
            {"type": "url", "name": "linear", "url": "https://mcp.linear.app/sse"}
        ],
    },
)
```

Each array you pass fully replaces the current one, so include every entry you want to keep, as this call does with `agent_toolset_20260401`. The session must be `idle` with no open workflow run; an open run causes a 400 error.